# Agent State and Configuration-Driven Behavior Compared

The plugin-settings skill in the plugin-dev plugin (anthropics/claude-plugins-official) shows several uses for a Claude Code plugin's `.claude/plugin-name.local.md` file. Two of them share one layout, YAML frontmatter (fields between `---` lines) above a markdown body, and fill it differently.

| | Agent State Management | Configuration-Driven Behavior |
|---|---|---|
| Sample file | `.claude/multi-agent-swarm.local.md` | `.claude/my-plugin.local.md` |
| Frontmatter fields | `agent_name`, `task_number`, `pr_number`, `coordinator_session`, `enabled`, `dependencies` | `validation_level`, `max_file_size`, `allowed_extensions`, `enable_logging` |
| Sample body | A task assignment and its success criteria | A note that strict mode is enabled for the project |
| Read by | Hooks | Hooks or commands |

The first pattern stores agent-specific state and configuration. The second stores options that steer the plugin's logic: a script reads `validation_level` into `LEVEL` and branches with a bash `case "$LEVEL" in` statement that has `strict`, `standard` and `lenient` arms. Its sample sets `validation_level: strict`, `max_file_size: 1000000`, `allowed_extensions: [".js", ".ts", ".tsx"]` and `enable_logging: true`.

A second contrast concerns an absent file, for which the skill shows two responses. The multi-agent-swarm plugin, which the skill cites as a real-world example, takes a quick exit: its `agent-stop-notification.sh` hook stops if the file doesn't exist. When the file is present, the hook parses `coordinator_session`, `agent_name` and `enabled`, and sends notifications to the coordinator if enabled, which allows quick activation or deactivation through `enabled: true/false`.

The other response appears among the skill's best practices, which advise providing sensible defaults when the settings file is missing. With the path held in `STATE_FILE`, its example is:

```bash
if [[ ! -f "$STATE_FILE" ]]; then
  # Use defaults
  ENABLED=true
  MODE=standard
else
  # Read from file
  # ...
fi
```